**Q: Small disk on this VM. Will the Claude Platform MCP tunnel containers log without limit, and do they come back if they exit?**

The reference Docker Compose file for MCP tunnels (research preview) handles both concerns for the `cloudflared` and `mcp-proxy` services. Each has these settings:

```yaml
restart: unless-stopped
stop_grace_period: 30s
logging:
  options:
    max-size: "10m"
    max-file: "3"
```

Logs are limited by `max-size: "10m"` and `max-file: "3"`, the restart policy is `unless-stopped`, and the grace period on shutdown is 30 seconds. The `setup` service has none of these lines. The optional `hello-mcp` sample service sets `restart: unless-stopped` but has no logging limits or grace period.